A developer supporting a finance team has approved accounting mappings and needs to know what shape Tres Finance expects when they are applied. The tres-erp-rule-suggestions skill, in the TRES Finance plugin for Claude Code, applies each rule through the MCP mutation upsertRule. Its input has `type` (for example "CUSTOM_RULE"), `identifier`, `name`, `accounts`, `filters` and `isIgnore`.

The `accounts` object has seven keys. Each is either null or an object with `name`, `value` and `type`:

```json
"accounts": {
  "inventory": {"name": "Digital Assets", "value": "uuid", "type": "asset"},
  "income": null,
  "expense": null,
  "fee": null,
  "gain": null,
  "loss": null,
  "unrealizedGainLoss": null
}
```

These keys differ from those in `rules.json`, so the developer maps `inventory_account` to `inventory` and so on, leaving unused fields null.